A market researcher, Arturo Cruz, has a notebook that groups and joins several large survey tables, and every run crawls. He knows pandas well and does not want to learn a new way of writing his analysis. The ClickHouse Best Practices plugin for Claude includes a skill named chdb-datastore for this situation. Its description says to use it when the user has tabular data, listing pandas DataFrame, parquet, csv, Arrow and json, and wants to filter, group, aggregate, join or speed up slow pandas. The skill provides chDB DataStore, which has the same API as pandas. For Arturo, that shared API is the useful part: the calls he already knows carry over. His survey exports are csv files, which are among the formats the skill names.